**Could a marketing colleague end up using our deployment tools through Claude?**

We exposed an engineering MCP server through a Claude Enterprise MCP tunnel. I figured the route is somehow tied to the people who set it up.

**Answer:** Yes, unless the server itself says no. A route is the path along which your proxy forwards requests to an MCP server, and Claude can call it on behalf of any member of your organization. The tunnel also doesn't authenticate to your MCP servers. To limit which members use the engineering server, restrict access on that server: require OAuth there and have the server allow only the people who should use its tools.